The IT lead at a ski resort finds that the install connecting Claude to the lift-maintenance log holds another connection's identifier. He plans to change the value, redeploy straight away, and sort out tokens afterward.

That sequence is wrong for an MCP tunnel in Claude Enterprise. A domain or ID that setup stored is corrected in three stages, in a fixed order:

1. Edit each wrong value, and hold off on deploying it.
2. Get credentials for the correct tunnel where they're needed, which can mean a connect token, a setup token, or a certificate authority (CA) added on that tunnel's page.
3. Deploy the corrected value.

The second stage is skipped when only the domain was wrong. His ID is wrong, so he checks whether it applies before deploying. Research preview tunnels can follow these stages only on release 3.0.0 or later.